A finance partner reviewing an AI budget request from a research division is not persuaded by general promises. She asks whether any comparable organization has measured what changed after it built something on Claude.

"Real results," the fourth part of Anthropic's The Enterprise AI Transformation Guide for Life Sciences, supplies before-and-after numbers from four organizations. Every customer example follows the same pattern: the challenge the organization faced, what it built on Claude, and the measured outcome. Those outcomes are reported across documentation time, analysis speed and submission quality. Anthropic says the guide draws its results from FutureHouse, Garvan Institute, Bluenote and Biomni. The finance partner can download the guide from the Life sciences AI adoption index page on claude.com.